Research preview tunnels in claude.ai call for extra reading before a Docker Compose setup of an MCP tunnel in Claude Enterprise. If you already have one, go through "Upgrading from research preview" first. The tunnel's page identifies it in any of three ways: it shows a **Beta** badge, it shows **Beta token**, or it has no **Connect tokens** section.